**The Endform plugin only reports bad tests, correct? Fixing them is still on me?**

No, it goes further than reporting. Endform is a service that runs an existing Playwright suite in parallel, and its plugin in the Claude marketplace lets an agent run tests there and find the failing, flaky, and slow ones. According to the listing, the agent can then act on what it found in two ways: it can fix those tests, or it can quarantine them, which means setting them apart from the rest of the suite. The listing names one more capability as well. With the plugin, an agent can verify user flows in a remote browser.